A developer on a video game studio's tooling team is confirming that Anthropic's access records for the studio's Claude usage are unaltered. She searches each API response for a field naming the record format and finds none, so she considers downloading raw bytes for every event first.

No such field exists. In the Access Transparency transparency log (beta, for eligible customers, read through the Claude Compliance API), neither the Activity Feed nor the proof endpoints state a leaf's version. Only the leaf's own bytes do, in an entry bundle, which is a run of consecutive leaf entries from `GET /v1/compliance/transparency_log/tile/entries/{index}`.

The download is unnecessary. She rebuilds the event's entry under each leaf version whose fields include all optional fields the event serves as strings, or under every version if it has none. The event verifies when its inclusion proof matches any one resulting leaf hash.